**Q: Our Claude apps gateway will sit inside the VPN anyway. Can I skip certificates and serve plain HTTP?**

Not for a shared deployment. The Claude apps gateway must be reachable over `https://` from developer laptops running Claude Code and from any browser used for sign-in. Browsers count because the gateway serves the device-verification page on the same listener.

You have two ways to provide TLS: supply a certificate through `listen.tls` in `gateway.yaml`, or run behind a TLS-terminating ingress. In both cases, set `listen.public_url` to the external origin.

At `/login`, Claude Code accepts a plain `http://` origin only when the gateway host is loopback, which means `localhost`, `127.0.0.1` or `::1`. A private address on the VPN doesn't qualify for that exception.